**Annotated log record: one request from a preserved-thinking conversation**

The record below comes from an application on the Claude API using a model with preserved thinking (Claude Fable 5.2 or 5.1, Claude Mythos 5.2 or 5.1, Opus 5.5+, Sonnet 5.5+, Claude Haiku 5.5). These models require the content before a replayed `thinking` block to be unchanged. Apart from `input_transformations`, the key names are the application's own.

```json
{
  "conversation_id": "conv-41",
  "turn_index": 5,
  "thinking_blocks_replayed": 3,
  "http_status": 200,
  "error_text": null,
  "request_id": "...",
  "input_transformations": [
    {"type": "thinking_dropped", "path": "messages.7.content.0", "reason": "prefix_binding_mismatch"}
  ],
  "mismatch_header": null,
  "system_hash": "...",
  "tools_hash": "...",
  "messages_hashes": ["...", "...", "..."]
}
```

**Identity and outcome.** A test probe and a production service should both write the conversation, turn, replayed-block count, status and request id for every request. `error_text` is filled on a 400.

**API evidence.** Every `input_transformations` entry is stored. `mismatch_header` holds `anthropic-thinking-prefix-mismatch` when it appears; Anthropic has not published that header, so null means "no diagnosis", and here a block was dropped regardless.

**Client digests.** One hash covers the canonical `system`, one the name-keyed `tools`, and one per replayed block covers the `messages` up to it. Comparing them across turns exposes the request where bound content changed, header or not.

**Counting calls.** If the application sets `thinking.block_binding.prefix_mismatch_behavior` to "error" and calls `/v1/messages/count_tokens` before each request, the rejection surfaces there first. It is the same 400 that `/v1/messages` gives, with the diagnosis header when present, so its status and text are worth recording in the same format.